A game studio points an agent on Claude Fable 5.1 at its library of 3D assets to find duplicates and broken references. The technical artist wants to hand the agent a stated allowance for the job, so that it has a number to work against.

On Claude Platform, task budgets are the way to give a model an explicit budget. They are in beta, and they work only on a model that supports them, so the artist's first step is to confirm whether Claude Fable 5.1 is among the supported models and to choose another if it is not.

The studio cannot rely on context awareness, in which the Claude API automatically injects tags telling a model its total and remaining context window. Only Claude Sonnet 4.5 and Claude Haiku 4.5 receive those tags. Claude Fable 5.1 does not, and developers never send the tags themselves.